Listing a tool in `tools` normally makes it available from the opening turn of a Claude Messages API conversation. To keep it out of reach until the conversation calls for it, the declaration carries one extra setting, shown below. Under the beta mid-conversation tool changes feature (beta header required, supported models such as `claude-sonnet-5-5`), the tool then stays withheld until a `role: "system"` message surfaces it with `tool_addition`, the same block that restores a tool after `tool_removal`. The setting that holds it back is `defer_loading: true`.

```json
{
  "name": "get_weather",
  "description": "Get the current weather for a location.",
  "input_schema": {
    "type": "object",
    "properties": {"location": {"type": "string", "description": "City name"}},
    "required": ["location"]
  },
  "defer_loading": true
}
```